A technical writer who occasionally commits code likes to annotate generously. In her patch to the Anthropic SDK for PHP, one note repeats in words what the next line does, and another spends six lines explaining a private helper. She asks whether thorough annotation could really hold up a review.

It can. REVIEW.md, the review instructions in the anthropics/anthropic-sdk-php repository, reports two kinds of comment as Important, as it does functional bugs. The first is a comment that restates the code. The second is a comment that runs past three lines on a symbol that is not public. Her first note falls under the first rule and should be removed. Her six-line explanation falls under the second and needs cutting to three lines or fewer. The length limit concerns non-public symbols only.